The owner of an online bookshop asks a simple question: at which moment does the assistant actually change my store, and do I get asked first? With the merchant-mcp-server in Anthropic's anthropics/commerce-agents repository, the live write is `apply_change`. It requires change provenance, the kind of record that `get_pending_changes` leaves. It re-checks the guardrails, and it is set to `always_ask`, the Managed Agents platform's approval prompt. Two other tools write without being staged. `save_memory` is validated and filtered, and it is also set to `always_ask`. `discard_change` is a write that needs change provenance. Among these three, the tool table marks `apply_change` and `save_memory` as `always_ask`.